To decide how much of the internet Claude's code can reach when a chat moves into its cloud environment, a Team owner picks one of four levels. Access can be shut off, limited to package managers, limited to domains on a custom list, or opened to all domains. For the unified Claude experience, which combines chat and Cowork, this choice is made with Allow network egress, under Organization settings > Capabilities > Code execution.